**Deciding who may sign in through a connector's OAuth app**

Preparing an OAuth app for sign-up with Claude from a connector, in beta, includes checking its audience. An app set to **Limited to your organization** has to be opened to other people, and doing so can lock out members who aren't test users until Anthropic grants approval. An app set to **Test users only** needs its test users added. Both values belong to one control on the **Settings** tab: **Who can link**.